**I expected groups made by API in Claude Enterprise to be tagged with something like an "api" origin. Mine says `direct`. Bug?**

That value is correct. `source_type: "direct"` covers every group your enterprise creates itself, whether in claude.ai organization settings or through the Admin API. The other value, `scim`, marks groups provisioned by an identity provider. A create request to `POST /v1/organizations/rbac_groups` returns an object like this:

```json
{
  "type": "rbac_group",
  "id": "rbac_group_01UvWxYzAbCdEfGhIjKlMn",
  "name": "Engineering",
  "source_type": "direct",
  "role_ids": [],
  "created_at": "2026-07-09T18:00:00Z",
  "updated_at": "2026-07-09T18:00:00Z"
}
```

The `id` carries the `rbac_group_` prefix, `role_ids` is an empty list because a new group has no roles, and `created_at` and `updated_at` hold the timestamps.